**`billing:attribution` tokens: the five revoking events**

`billing:attribution` connections in Claude Platform OAuth (beta) let an app bill a customer's Claude organization. Their tokens, including the current access token, are revoked by any of these:

1. The customer or the app unlinks.
2. The app exchanges the code of a newly approved authorization request with different scopes for the same user profile, which replaces the earlier connection.
3. The workspace that the tokens run in is archived.
4. A replaced refresh token is sent again more than 30 seconds later.
5. The app revokes one of the connection's tokens at the revocation endpoint.